**Q: My cost spreadsheet prices every prompt cache read at a tenth of the base input price. The Claude Sonnet 5.5 row no longer matches what we're paying. What did I miss?**

A price cut. On October 7, 2026, prompt cache reads on Claude Sonnet 5.5 went from $0.20 USD to $0.10 USD per million tokens. Expressed as a multiplier, that's 0.05x the base input price, down from 0.1x. Cache writes and every other price stayed where they were, so only the read figure in that row needs editing.

The spreadsheet's single multiplier is the deeper problem. What a cache read costs depends on the model, and no one figure covers them all. Store a cache read price for each model you use, and don't copy Claude Sonnet 5.5's 0.05x into other rows.